`billing_policy` is a request parameter that the Anthropic Python SDK began supporting, in beta, with version 2.10.0 on 2026-11-17. Billing-related errors came in the same release: the `contract_spend_limit_reached` error code on messages, the `user_profile_billing_not_authorized` error code, and a set of error codes for linked billing refusals.